An animation studio owns a rack of machines where its build scripts already run. The pipeline developer is planning an assistant and asks where its commands would execute, and whether the studio's hardware is an option.

In Claude Managed Agents (beta), the environment answers that question, since it defines the sandbox in which the agent runs. There are two kinds. A cloud environment is an Anthropic-managed sandbox, selected with `"type": "cloud"` in the config. A self-hosted sandbox runs tools on your own infrastructure, which matches the studio's rack.

For a first trial, the cloud kind looks like this in the Python SDK, where `client` is an `Anthropic()` client:

```python
environment = client.beta.environments.create(
    name="pipeline-trial",
    config={
        "type": "cloud",
        "networking": {"type": "limited", "allow_package_managers": True},
    },
)
```

A session, which is one running instance of the agent, then references the environment through `environment_id=environment.id`.